**`401` `authentication_error` from a federation exchange**

`authentication_error` with status `401` and the message `Authentication failed` is a response that a Workload Identity Federation exchange with Anthropic can return when it fails. The response is opaque: it does not say why the identity token, for example an Okta JWT, was denied. The deny reason appears in the Claude Console instead, on the authentication history page at `platform.claude.com/keys/workload-identity?tab=history`.